A support bot for a bicycle shop runs on Claude Opus 5.5. Its developer read the Claude API's diagnosis header on a broken request, saw one cause named, and planned a single fix as the whole job.

That plan may undercount the work. Preserved thinking checks each `thinking` block against the system prompt, tools and messages that came before it. When several edits land on the same request, the API reports only the earliest: the diagnosis header names the cause for the first failing block, and the kind says `multiple`. A kind of `multiple` therefore means more edits sit behind the one named. To list them all, run `prefix_diff.py` on the first-break pair, the two requests where the conversation's history first diverged. It prints one line for every edit, and each line needs its own fix.